Reconciling two reports, a support operations manager adds up each employee's Claude activity in Slack and gets a smaller figure than the organization-wide summary shows. He assumes rows went missing during export.

The gap is expected. His per-person numbers come from the optional `claude_tag_metrics` field of the Claude API's beta List User Activity endpoint, `GET /v1/organizations/analytics/users`, available on a Claude Enterprise plan with an API key that has the `read:analytics` scope. The field covers Claude Tag activity in Slack by users who have linked a Claude account. Activity by Slack users who have not linked an account appears only in the `/summaries` Claude Tag counts, so the per-user rows do not add up to those counts.

He should take totals from `/summaries` and use `claude_tag_metrics` for individual breakdowns. On deployments that do not offer Claude Tag reporting, the field is omitted from the response.